**Q: Is there a way to control my Sonos speakers while I'm chatting with Claude?**

Yes. The Claude marketplace has a listing called Sonos, at claude.com/marketplace/plugins/sonos-mcp, with the tagline "Control your Sonos system". According to that listing, the plugin lets you control your Sonos system directly from Claude, without leaving the conversation. The page carries an "Add to Claude" button.

The Sonos listing describes playback of music and radio, grouping and ungrouping of rooms, moving music from one room to another, seeing what's playing anywhere in your home, and setting volume and mute on a speaker or a group. It names 24 tools in all, among them `play_track`, `pause` and `get_now_playing`.